# Questions and answers: managing member access in Claude for Government

**A member lost a laptop. How do I end their sessions?**
Open that member's row menu on the Users page and pick **Sign out everywhere**. Release 2026.09.16.1 added this action, which ends every session the member has. In the Compliance API it shows up as `user.sessions_revoked`.

**If I switch Claude Code off, do signed-in members keep it for a while?**
No. Release 2026.09.10.1 changed the "Claude Code" and "Claude for Microsoft 365" switches under Config > Product availability so that turning a product off applies at once to members already signed in. Before that, it waited for the product to re-read its settings.

**What does someone see when signing in to Claude for Microsoft 365 while it is off?**
The sign-in page tells them that it is off, a message added in the same release.

**Why was a member asked to choose an account in Claude Desktop?**
Release 2026.09.22.1 sent a Claude Desktop sign-in through the identity provider when it directly follows another app sign-in in the same browser. The member may then be asked which account to use.

**What should members read on the device sign-in approval page?**
Release 2026.09.22.1 updated it to show the name of the application that asked to sign in. It also warns if the request came from a different network address than the member's browser.

**How do I email everyone about a change?**
Organization owners and tenant admins can use **Copy user email addresses** on the Users page, added in 2026.09.22.1. Deactivated people are left out, and the addresses come comma-separated, or semicolon-separated for Outlook.